Priya left her desktop serving coding sessions with `claude remote-control` and went to lunch. One session crashed, and she assumed she had to walk back to her desk to revive it.

She may not need to. That command runs Remote Control in server mode, where a single Claude Code process serves sessions to claude.ai/code and the Claude mobile app. If a served session crashes, she can send it a message from a connected device, such as her phone, and Claude Code serves it again. This recovery requires Claude Code v2.1.238 or later.

The flags used at startup decide whether this works. When the server was started with `--spawn=session`, `--continue`, or `--session-id`, the server exits after the crash. In that case a message is not enough, and Priya has to restart the server.